**Two `GET` routes look close to each other in the Claude Managed Agents vault API. What does each one return?**

They read different levels. `GET /v1/vaults/{vault_id}` is GetVault, and it gets the details of the vault, the container that you attach to sessions with `vault_ids`. `GET /v1/vaults/{vault_id}/credentials/{credential_id}` is GetCredential, and it gets the metadata of one credential, meaning one individual secret stored in that vault. To see which credentials a vault holds, use a third route, ListCredentials, at `GET /v1/vaults/{vault_id}/credentials`. Python and TypeScript expose the two single-resource reads as `client.beta.vaults.retrieve` and `client.beta.vaults.credentials.retrieve`. All of these routes are part of the Managed Agents beta and need the `managed-agents-2026-04-01` beta header, which the SDK adds.